**`tab_id` on browser actions**

`tab_id` is an optional field (a string or null) on several inputs in the Claude Messages API browser toolset. For the `type` and `wait` actions it names the tab to act on, and it defaults to the active tab when omitted. The `scroll` and `javascript_exec` actions accept an optional `tab_id` as well. On the wait input it appears like this:

```
BrowserWaitInput
  duration: number
  tab_id: optional string or null
```